**Is there a built-in way to ask our employees whether Claude is actually useful to them? We're on the Enterprise plan.**

Yes. Claude Enterprise has in-app surveys, which are now generally available. They ask the members of your organization how Claude is helping them, and the questions appear inside Claude as a short card at a natural break in a person's work.

Your admins control the survey. They choose which questions are asked and which people receive them, so the questions and the audience are decided within your own organization.